To gather an agent's finished files into memory, keyed by name, an application built on Claude Managed Agents (beta) walks the session's file listing once the turn is done. Mounted inputs appear in that listing too, and the `downloadable` flag is the way to pass over them. Entries also carry `id`, `filename` and `size_bytes`. The TypeScript SDK calls involved are `client.beta.files.list` and `client.beta.files.download`:

```ts
const outputs = new Map<string, string>();
for await (const f of client.beta.files.list({
  scope_id: session.id,
  betas: ["managed-agents-2026-04-01"],
})) {
  if (!f.downloadable) continue;
  const resp = await client.beta.files.download(f.id);
  outputs.set(f.filename, await resp.text());
}
```